A developer who has an endpoint such as `https://reports.example.com:8443/daily` and wants a Claude Managed Agents (beta) sandbox to reach that server has to strip the address down first. The `https://` scheme goes, the `:8443` port goes, and so does the `/daily` path, leaving `reports.example.com`. That hostname, or a wildcard pattern such as `*.example.com`, is the form accepted by the list of reachable hosts in a cloud environment with `limited` networking. The list is called `allowed_hosts`, written `AllowedHosts` in the C# and Go SDKs and `allowedHosts` in the Java and PHP SDKs.